Should a charter-bus company stand up a cluster just so Claude can reach its internal fleet calendar? The calendar runs on a single VM, and the developer has never set up such a connection.

No cluster is needed. An MCP tunnel on Claude Platform (research preview) connects a workspace to private Model Context Protocol (MCP) servers through a tunnel stack, cloudflared plus Anthropic's proxy, installed inside the network. The deployment target decides the install method. A Kubernetes cluster calls for the Anthropic Helm chart. A single host such as a VM, or local testing, calls for Docker Compose, which fits the bus company.

As a first-time user, the developer should start with the quickstart, which pairs Docker Compose with a sample MCP server and gets a tunnel working locally. The production deployment on the VM comes after that.